# Design note: waiting on long-running tool calls in the Claude Messages API

Some tool calls are still running when an application sends its next request. The Claude Messages API (`POST /v1/messages`) represents such a call with a `tool_result` whose `status` is `running`, and it offers a wait tool that the model calls when it has nothing to do until a running call has a result.

```json
{"type": "wait_20261101", "name": "wait", "max_wait_seconds": 600}
```

**When to declare it.** Put the tool in `tools` from the conversation's first request, so that the tool list does not change midway. Declaring it becomes mandatory once `messages` contains a `tool_result` with `status` `running`, or a later result for that same call.

**Who does the waiting.** Your code does. The API does not wait after a `wait` call, so the application picks the moment for the next request. Send it when one of these happens:

- A result is ready.
- Any `timeout_seconds` in the `wait` call's input has passed.
- Your `max_wait_seconds` has passed.

The optional `max_wait_seconds` is the longest that one wait may last, from 1 to 86400 seconds. The model is told this limit, but the API does not enforce it, so the application needs its own timer to end the wait.

**What the next request carries.** The `wait` call gets a `tool_result` of its own. Every result that is ready travels as a separate `tool_result` with the `tool_use_id` of the call that it belongs to.